A checkout button is pressed with the same action as any harmless link, so an approval list holding only `javascript_exec` and `file_upload` lets a purchase through unasked. Messages and agreements to terms behave the same way. Widening the list brings them to a person:

```python
GATED = {"javascript_exec", "file_upload", "left_click", "type"}
```

Even then, the reviewer's decision rests on the most recent state report, and the page may change before execution. Both caveats apply to the `confirm` callable of the beta browser toolset in the Claude Python and TypeScript SDKs.